`shared/evals/report/build-report-lite.mjs` ships with the claude-api skill and is not part of the user's repo. To regenerate an eval's `report.html`, a teammate first runs any `/claude-api` command, which extracts the lite builder together with the guides, and then runs the builder with `node`. These commands use the full `build-report.mjs` if it exists and the lite builder otherwise:

```bash
R="<base directory>/shared/evals/report"   # the "Base directory for this skill" shown when the skill loaded
B="$R/build-report.mjs"; [ -f "$B" ] || B="$R/build-report-lite.mjs"
node "$B" .claude/hillclimb/<flow>/
```